Switching the Claude Desktop release channel from Latest back to Stable, on Mac or Windows, leaves the installed version in place. The app only moves to newer versions, so the Latest build stays until a newer Stable version comes out. During that wait the computer gets no Stable updates, including urgent fixes, which can contain security fixes. A Latest update that has already downloaded still installs on restart. Don't reinstall to get back sooner, because reinstalling can put data stored on the computer at risk, especially on Windows.